An IT lead named Hollis pins one Claude Code version across forty laptops. Engineers are asking for newer models to check each other's work, and he needs to know how far to upgrade.

These requests concern the advisor tool, which lets Claude consult a second model during a task. Several choices carry a minimum Claude Code version:

- Fable 5.1 requires v2.1.257 or later.
- Sonnet 5.5 as the advisor for an Opus 4.7 or Opus 4.8 main model requires v2.1.287 or later.
- Haiku 5.5 as the main model or as the advisor requires v2.1.293 or later.
- Fable 5.2 requires v2.1.321 or later.

Upgrading alone doesn't unlock Fable, since Fable models also require Fable access. The advisor is deprecated, too. Using it after it turns off in January 2027 means setting `CLAUDE_CODE_ENABLE_DEPRECATED_ADVISOR` to `1` and restarting, which requires v2.1.353 or later.